To keep a team's laptops and pipelines on one release of the Anthropic Terraform provider, share the release that Terraform first picked. That choice happens during `terraform init`, which takes the newest provider release available and notes it in a lock file. Once the lock file is in the repository, all machines use the same release, and it stays pinned until you run `terraform init -upgrade`. The file to commit is `.terraform.lock.hcl`.